A build-server assistant runs under a restricted account, and half the repository is mounted read-only. When Claude tries to save a fix there, the operating system refuses, and the developer only logs the exception locally, leaving Claude with no answer.

File operations for the Claude API text editor tool (`str_replace_based_edit_tool`) run in the developer's own environment, so permission failures surface in the application's code. Whether the trouble arises while creating, reading or modifying a file, the application should return it as an error `tool_result` block in a `user` message, with `is_error` set to `true`:

```json
{
  "type": "tool_result",
  "tool_use_id": "toolu_01A09q90qw90lq917835lq9",
  "content": "Error: Permission denied. Cannot write to file.",
  "is_error": true
}
```

That wording suits the refused write on the read-only mount. The `tool_use_id` ties the error to the specific call Claude made.